**Q: Can you break down which capabilities Gradient Labs relies on Claude for?**

Anthropic's case study lists four for the company's financial services support platform. Intent classification and reasoning comes first: Claude analyzes a customer query and picks the appropriate response path using the Gradient Labs knowledge graph. Second is the execution of standard operating procedures, where Claude follows complex multi-step processes, determines next steps and uses relevant tools. Third is response generation, which produces natural, human-like replies with the quality and tone required for regulated financial institutions. The fourth is knowledge graph integration, in which Claude reads queries in the context of the company's comprehensive knowledge base to give accurate, contextual answers.